**Scope of `user-profiles-billing-2026-10-01`**

`user-profiles-billing-2026-10-01` is required on the Claude API only for requests that send `billing_policy`. Other requests don't need this linked billing beta header. The feature is part of Claude Platform OAuth, a Beta Service, which means prerelease software. Endpoints, parameters and behavior can change during the beta, and it might not be suitable for production use.